# Incident review: an upgrade retried too early in self-hosted Claude Managed Agents

**Summary.** In this illustrative incident, a Kubernetes upgrade of self-hosted Claude Managed Agents took longer than needed because the operator reran Helm without checking the database migration, the schema change that a Kubernetes Job applies before the servers start.

**What happened.** `helm upgrade` timed out, and the operator ran it again at once. The timeout had not stopped the migration Job, and the new attempt restarted an index build that was unfinished. On the second attempt the operator read the migration log, which kept repeating `a migration still waits for {lock}`.

**Cause.** That line, like `the database ended a migration's wait for {lock}`, means that another transaction is blocking the migration.

**Resolution.** The log line carried no `pid`, so the operator found the waiting migration's row in `pg_stat_activity` and used `pg_blocking_pids(pid)` on it to identify the blocker. Ending it was possible:

```sql
SELECT pg_terminate_backend(<pid>);
```

The team let the transaction finish instead, because termination discards uncommitted work. Once the Job had finished, `helm upgrade` was run again.

**Changes to procedure.**

- After a Helm hang or timeout, read the migration log and check the Job's status before any retry.
- A log with no sign of trouble can mean that a large database needs more time. Let the Job finish, then rerun `helm upgrade`.
- With a blocked migration, rerun Helm only after the Job finishes or fails.
- Repeating the migration is safe, so a failed upgrade is recovered by reading the logs, fixing the cause and starting the new release again.